**Seeing how Claude Sonnet 5.5 interprets a thin tool result**

Given only `{'temperature': 65, 'condition': 'Rainy'}` from a mock weather tool, Claude Sonnet 5.5 recommended holding an outdoor Paris dinner indoors. It also told the user about the gaps, since the tool had offered no hourly forecast, no rain chances and no wind. The reasoning behind that caveat was readable in the Claude API response, where the model called the returned data sparse and planned to be upfront about its limits. In this Claude Cookbook example, that reasoning was visible because the request set `"display": "summarized"` in the `thinking` parameter, which produces a summarized thinking block.